**One of our Linux servers has an AWS profile I don't want Claude touching. Can I block just that machine? Claude Desktop, Bedrock.**

Yes. Keep that host's name off `sshHostAllowlist`, the key that lists which SSH hosts Claude Desktop allows, and make sure that none of the list's wildcards match the name. New SSH sessions and connections under that name are then refused, so no new Claude Code session signs in to Amazon Bedrock with that host's AWS profile.

Deliver the key where users can't change it. Don't count on this to end a Claude Code engine that is already running on the server. Stop its processes on the host, and revoke its credentials in AWS.